A hedge fund quant sees today's gap between the US 10Y Note future and its cheapest deliverable bond, but one reading doesn't say whether that level is ordinary or unusual for recent months.

Step five of `/analyze-bond-basis`, a command in the partner-built LSEG Financial Analytics Plugin in Anthropic's anthropics/financial-services repository, adds the history. The command tells Claude to call `tscc_historical_pricing_summaries` for both the future and the cheapest-to-deliver (CTD) bond, using these settings:

```
tenor: "3M"
interval: "P1D"
```

With price history for both instruments, Claude is told to assess three things: the basis trend, its volatility and its historical range. The quant finds the outcome in the historical context part of the final report and can set the current basis against the range seen over the 3M window.